A game developer, Joon, keeps shared level files in a folder outside his project. He added `Edit(*)` to his Claude Code allow rules, the permission rules that let a tool run without manual approval, and he is still asked whenever Claude edits those shared files.

An `Edit(*)`, `Write(*)`, or `NotebookEdit(*)` allow rule pre-approves the tool only in the working directories. Covering paths outside them takes the bare name of each tool, such as `Edit` or `Read`:

```json
{
  "permissions": {
    "allow": ["Edit", "Read"]
  }
}
```

Some calls still aren't pre-approved, including writes to protected paths and reads from network paths. The difference between the two forms depends on version: Claude Code versions before v2.1.317 treat the `(*)` form as the bare name, and later versions can too if Anthropic turns the working-directory limit off.